Until November 30, 2026, a project on Claude's Team and Enterprise plans was a folder that bundled chats with files and instructions, and members opened every chat themselves. When the redesigned projects reached those plans in beta, that older kind stayed available without changes to how it works: members can still make new ones, and both kinds show up in a single list. Anthropic now calls the folder-style kind classic projects.